**Quiz: what does this response prove about preserved-thinking enforcement?**

An application calls Claude Opus 5.5 on the Claude API and never sets `prefix_mismatch_behavior`. Its developers want to know whether a replayed `thinking` block that no longer matches its conversation (a failure of the preserved-thinking check) causes a 400. Their tests send the `thinking-binding-controls-2026-08-01` beta header and omit the field. Judge each result.

**1. An edited history returns 400. The unedited version was not tried.**
Inconclusive. The 400 belongs to the check only if the identical request with the unedited history avoids it.

**2. The history came from a different model.**
Invalid test. The model being probed must have produced the history itself, and a thinking block must come after the edit.

**3. The response succeeds and holds two `thinking_mismatch_allowed` entries.**
Two blocks failed the check and this request got no error. With the header alone, each failed block on such a request yields one entry.

**4. After result 3, the team concludes that it will never see the 400.**
Wrong. On Claude Opus 5.5, as on Claude Fable 5.1, Claude Sonnet 5.5 and Claude Haiku 5.5, a failing request without the field may go either way, and one outcome is no promise. The team should go append-only or set the field, which opts in to enforcement, or else handle both cases.

**5. The response succeeds with an empty array.**
Nothing is proved.

**6. The edited request went through the Message Batches API, which returned 200.**
Nothing is proved here either. That API answers 200 whether or not the request got the check's error.

**7. An engineer offers to run the self-test of the enforced path against live traffic.**
Decline. That test runs with a test key and stays away from production traffic.